Straightforward reads and writes in Dataverse go to MCP, while high-volume operations and analytics go to the Python SDK. Data-plane commands and MCP proxying are routed to the Dataverse CLI, and solution and tenant operations to the PAC CLI. The user does not make these assignments by hand: the agent chooses automatically for each task. That division of work is how the listing for the Microsoft Dataverse plugin, a plugin for coding agents, describes its behavior.